**Q: My company login ran out and Claude Code just stopped. It used to carry on with the Console sign-in I'd saved. Is this a bug?**

It's an intended change. With version 2.1.340 (December 8, 2026), Claude Code was changed to usually stop when a Team or Enterprise login expires, instead of continuing on a saved Console sign-in. The change was described as "usually", so it isn't a guarantee for every case. If you are on a Team or Enterprise plan, don't count on a saved Console sign-in taking over once that login expires.